**Q: Both of my `.env` files have `CMA_SANDBOX_WORKSPACE_KEEP=0`, so I went ahead and archived a pile of sessions during our rollback to 0.16.x. Their files are safe through the re-upgrade, correct? (Self-hosted Claude Managed Agents, Docker Compose.)**

They aren't. That setting turns off idle cleanup, which deletes a session's `/workspace` files after it has been idle for a set time. The upgrade does its own separate removal: it deletes the volumes of sessions that were archived, deleted, or lost in a restore, whether idle cleanup is on or off.

Your archived sessions fall into that group. Their volumes are still on disk today, so copy them before you upgrade again. Sessions outside that group get their pre-rollback files back in `/workspace` when you upgrade.